An agency's IT manager, Fatima, meant to limit customization to plugins for just two areas of Claude Code. After her templating script wrote an object as the value, developers find everything locked.

The key is `strictPluginOnlyCustomization` in Claude Code's managed settings, the policy deployed to every developer's machine. It accepts a boolean or an array of surfaces, the areas it can lock. In Claude Code v2.1.282 or later, a value that is neither a boolean nor an array is treated as `true`, which locks all four surfaces.

A different mistake errs the opposite way. An array entry that the running version doesn't recognize as a surface locks nothing. A status note counts such entries so administrators can check them for typos.

Fatima changes the value to an array naming her two surfaces, then checks that no status note counts unrecognized entries.